**Reference: the web search configuration of an agent in the Anthropic Terraform provider**

The Anthropic Terraform provider (`anthropics/anthropic`, in public beta) includes a data source named `anthropic_beta_agent`, which retrieves a Claude Managed Agents agent by its `agent_id`. Among the values it returns is the block `tools.agent_toolset_20260401.configs.web_search`, which describes the configuration of the web search tool. All of its contents are read-only.

Five attributes sit at the top of the block:

| Attribute | Type |
|---|---|
| `allowed_domains` | List of String |
| `blocked_domains` | List of String |
| `enabled` | Boolean |
| `permission_policy` | Attributes (nested) |
| `user_location` | Attributes (nested) |

The first nested attribute, `permission_policy`, is the permission policy for tool execution. Its nested options are `always_allow`, `always_ask` and `auto`, the same three that appear in the `permission_policy` blocks of `configs.write` and `default_config` in this toolset.

The second, `user_location`, holds an approximate user location that serves to localize search results. It is made of four String fields, and two of them follow a named standard:

- `city` is a city name.
- `country` is a two-letter ISO 3166-1 country code, written in uppercase.
- `region` is the name of a region or state.
- `timezone` is an IANA timezone identifier; the example given is "America/Los_Angeles".

A full path to one of these fields joins the block names in order. The timezone, for instance, is found at `tools.agent_toolset_20260401.configs.web_search.user_location.timezone`.